**We run Claude Code with telemetry turned off, and after updating, auto mode started prompting or refusing more often. What changed?**

Claude Code 2.1.319 changed how auto mode behaves when telemetry or feature flags are off, including when traffic goes through an LLM gateway. Auto mode can check a tool call in two ways: a check on the server, or a classifier built into Claude Code. Since that release, a call the server can't check is asked about or denied, and Claude Code no longer falls back to the built-in classifier. To keep using the built-in classifier, set this environment variable:

```bash
CLAUDE_CODE_AUTO_MODE_SERVER=0
```

The change left Bedrock, Vertex and Foundry as they were, so sessions on those providers behave as before.